Tenants message a property-maintenance portal about leaks and broken heaters, and a C# service sends each message to Claude through Microsoft Foundry for triage. When a ticket stalls, the developer cannot tell whether the time went to Claude or to the database.

OpenTelemetry tracing in the Anthropic SDK answers this. On Microsoft Foundry it is available for the Messages API with all models, so each triage request can appear as a span, a traced unit of work, nested in the portal's own traces. He installs the SDK and, since the app has no OpenTelemetry SDK yet, a console exporter that prints spans:

```bash
dotnet add package Anthropic
dotnet add package OpenTelemetry.Exporter.Console
```

He registers the tracer provider before the first call and calls Claude from inside one of his own spans. One limit affects his roadmap: Managed Agents is not among the APIs listed for SDK tracing on Microsoft Foundry.